**When did Anthropic's console start showing usage and billing? I remember a time without it.**

The date was June 27, 2024. That is when the Usage, Cost and Rate Limits tabs were released in Anthropic's Developer Console, according to the evaluation answers in the Claude Cookbook guide "Retrieval augmented generation" (July 2, 2024). The three tabs showed API usage, billing details and rate limits. In that evaluation, a generated answer gave the date and the three kinds of information without naming the tabs, and the Claude 3.5 Sonnet judge still marked it correct, treating the tab names as a minor detail.